A firmware engineer wants his build machine to show up as a choice in the Claude desktop app's environment selector, and he prefers to define it in a file. He needs to know which fields the entry must have.

The setting is `sshConfigs`, which the desktop app reads from user or managed settings. It is unset by default. Its value is an array of objects, one per SSH connection, so even a single machine goes inside square brackets. Three fields are required in each object: `id`, `name`, and `sshHost`. Two more are optional: `sshPort` and `sshIdentityFile`.

A minimal entry in his `~/.claude/settings.json` adds a connection named `Dev VM` that connects to `dev.example.com`:

```json
{
  "sshConfigs": [
    {
      "id": "dev-vm",
      "name": "Dev VM",
      "sshHost": "dev.example.com"
    }
  ]
}
```

For a second machine, he adds another object to the array.